On Friday afternoon the owner of a car detailing shop remembers that a few bays stood empty this week because customers never arrived. He wants to know who they were and to invite them back. His appointments live in GoHighLevel.

MakeBox's Appointment Booking for GoHighLevel plugin for Claude has a skill for this, `handle-no-shows`. A no-show is a customer who missed an appointment. The skill lists the GoHighLevel customers who missed theirs, notes who came and who did not, and writes a message to rebook them.

Its description says to use it when someone asks about no-shows, missed appointments or who did not come. The owner asks who did not come, which gives him the list of names and a written rebooking message.